"Scope first; don't gap-analyze a law that doesn't apply." Under that principle, an AI regulation that clearly misses the company gets a brief answer and no analysis. It may cover another jurisdiction or sector, the company may fall below its threshold, or the line between builders and deployers of AI may exclude the company. The prescribed reply is "Doesn't apply. Here's why: [reason]. No action needed." Both the principle and the wording come from reg-gap-analysis, a skill in Anthropic's ai-governance-legal plugin in anthropics/claude-for-legal.